`panel` is the option that decides when the Code Modernization plugin's early-access live progress pane appears. It takes three values. `auto`, the default, opens the pane by itself and draws the show bar, a row above the prompt with a **show pane** button, while the pane is hidden. `command` opens the pane only when the button or `/modernize-panel` asks. `off` neither opens the pane nor draws the bar.